**I'm convinced our proxy is stalling. The Claude API stream goes dead for minutes in the middle of a tool call, then a burst of events lands. How do I rule out the network?**

Check the size of the tool argument first. Unless a tool sets `eager_input_streaming: true`, the Claude API holds each tool-input parameter until it has been completely generated and validated. Only then does it emit the `input_json_delta` events, which carry the argument's JSON. A parameter of 20K tokens means a multi-minute gap with nothing on the stream, followed by the data. If the silences line up with large arguments, you're seeing the default buffering. Setting `eager_input_streaming: true` on that user-defined tool removes the wait, though your client then has to cope with invalid JSON.